Hoping a brand-new token would be accepted, the author of a brewery's tasting-note writer added a loop that re-requests the VM's managed identity token before every call to the Claude API. The exchange still returns an opaque `401` `authentication_error` with the message `Authentication failed`.

The loop cannot help. Azure issues managed identity tokens with up to 24 hours between `iat` and `exp`, caches each resource's token for that window, and has no mechanism for forcing an early refresh. The Anthropic federation issuer, which registers the Microsoft Entra tenant for Workload Identity Federation, rejects such tokens under its 1-hour default.

The change belongs on Anthropic's side. Set this on the issuer in the Claude Console or through the Admin API:

```json
{ "max_jwt_lifetime_seconds": 86400 }
```

With that longer limit, a leaked Entra token also stays exchangeable for longer.